**Per-user MCP servers, skills and dynamic config in the Claude Office add-in**

When the Claude Office add-in needs per-user MCP servers, skills, or dynamic config, the admin hosts a bootstrap endpoint and points the add-in at that endpoint. Anthropic's `claude-for-msft-365-install` plugin supplies the command for building it. The plugin is installed first:

```bash
claude plugin marketplace add anthropics/financial-services   # if not already added
claude plugin install claude-for-msft-365-install@claude-for-financial-services
```

Inside the session, the endpoint is then built with `/claude-for-msft-365-install:bootstrap`.